A genealogy app loads hundreds of transcribed letters into one Claude request, nearly filling the context window, and asks for a family history. The history is cut off, and the response offers no token for continuing it.

Resumable Messages (beta, header `resumption-2026-10-08`) continues a stopped turn with a resumption token, but not every stop provides one. No token is returned when the resuming request wouldn't fit in the context window or the request size limit, which matches this case. A compaction request never gets a token either. A short response might not get one, and other conditions can also prevent it, so these cases aren't a complete list.

Sending fewer letters per request leaves room for the resuming request. The app should still treat the token as optional: at `max_tokens`, `server_timeout` or `pause_turn`, a `resumption` field of type `unavailable` in `stop_details` marks its absence.